**Hi! I have students who need a translated worksheet, and I also want a diagram to project on the board. Where would those end up when Claude uses the differentiation skill? A whole separate file?**

Both stay on the lesson's Design canvas, the single workspace that holds the lesson's printable pages. The `k12-lesson-differentiation` skill in anthropics/k12-teacher-skills tells Claude to put translations, or any extra printable, on their own page of that same canvas as another series of artboards (an artboard is one printed sheet). A graphic that you project for the class is handled separately: it goes on its own Design canvas page named "Teacher figures".